Raj freelances as an automation developer and has just written a tool that switches which Plugin version a client's staff receive. A second client, a startup whose organization is on Claude Platform (the Claude Console), asks for the same tool.

He has to check the type of organization first. The tool relies on the Plugins API, including the Update Plugin endpoint `POST /v1/organizations/plugins/{plugin_id}`, and the Plugins API is available to Claude Enterprise organizations only. Claude Platform (Claude Console) organizations cannot use it, so the startup's organization is ruled out.

A second exclusion applies too: the Plugins API is not available to organizations with HIPAA readiness enabled. Raj's intake questions should therefore confirm that a client is on Claude Enterprise and that HIPAA readiness is off.